Requests in the Claude API Rust SDK come in two forms, non-streaming and streaming. The non-streaming form is `create()`. When a command-line tool should print words while Claude is still producing them, it needs the streaming form, which is `client.messages().create_stream(params)`.

```rust
let mut stream = client.messages().create_stream(params).accumulate().await?;
while let Some(event) = stream.try_next().await? {
    if let Some(text) = event.text_delta() {
        print!("{text}");
    }
}
```

The streaming call is also the one to pick when `max_tokens` is above 21,333, since `create()` with the default timeout fails before sending such a request.